Yuki builds a support tool on the Claude Code SDK, with telemetry turned off. While Claude is partway through a turn, her code forwards text from another system into the conversation. She needs to know whether that text will be treated as though the user wrote it.

Claude Code 2.1.332 changed this behavior. Mid-turn messages from the SDK and from `claude -p` now count as the user's where feature flags aren't fetched, as on clouds or with telemetry off. The change applies from Opus 4.8 on. Yuki's tool runs Opus 5.5 with telemetry off, so both conditions hold.

Her forwarded text doesn't come from the user, so she follows the release's instruction for relayed text and marks each such message this way:

```
isSynthetic: true
```